**Before and after: replacing hand-written Claude beta headers with the Python SDK**

**Before.** A service called the Claude API over raw HTTP and assembled its own headers. To use context editing, a beta (an experimental feature outside the standard API), it sent:

```http
POST /v1/messages
Authorization: Bearer YOUR_API_KEY
anthropic-version: 2026-10-21
anthropic-beta: context-management-2025-06-27
content-type: application/json
```

The `anthropic-beta` value had to match the exact name documented for the feature. The service also kept a lookup table, because some beta APIs are tied to endpoints and need a particular header on every request, which raw HTTP callers must add themselves:

| Endpoints | Required beta header |
| --- | --- |
| `/v1/tunnels` | `mcp-tunnels-2026-06-22` |
| `/v1/agents`, `/v1/sessions`, `/v1/environments` | `managed-agents-2026-04-01` |
| `/v1/memory_stores` and sub-resources | `agent-memory-2026-07-22` |

The table needed a guard as well. On memory store endpoints of the Claude API, the memory header takes the place of the Managed Agents header, and a request holding both gets a `400` error.

**After.** With the Claude Python SDK, the same message request becomes:

```python
client = Anthropic()

response = client.beta.messages.create(
    model="claude-opus-5-6",
    max_tokens=1024,
    messages=[{"role": "user", "content": "Hello, Claude"}],
    betas=["context-management-2025-06-27"],
)

print(response.content)
```

**What changed.** The beta name moved into the `betas` list, and the SDK now writes the `anthropic-beta` header. The lookup table was deleted, since the `client.beta` namespace attaches the three endpoint-scoped headers automatically. The guard went with it: the SDK picks the correct header for each endpoint, so its memory store calls do not pair `agent-memory-2026-07-22` with `managed-agents-2026-04-01`. Any code path that still makes raw HTTP requests to those endpoints has to keep both the table and the guard.